**Our organization has HIPAA readiness enabled. Do local sessions vanish from the Compliance API altogether?**

Not all of them do. Local sessions are sessions that run on users' machines, and with HIPAA readiness enabled the Compliance API leaves out those from every product other than Cowork and Claude Code. Cowork and Claude Code are not affected by that exclusion, though other limits still apply to them, such as the omission of local sessions under zero data retention. The retention horizon also changes: local session transcripts are kept for 30 days in organizations with HIPAA readiness enabled, compared with the default of 6 years.